Step 5 of `/claim-chart`, a skill in the litigation-legal plugin of Anthropic's claude-for-legal repository, is titled "Indirect, divided, willfulness" and applies only to patent infringement charts. Its instruction to Claude is "Flag, don't opine." Four issues fall under it: induced infringement under §271(b), contributory infringement under §271(c) (a component especially made for infringing use), divided or joint infringement under §271(a), and willfulness.